Infrastructure engineer Raúl uses a Mac at a company that routes traffic through a MITM proxy with a custom CA. He pointed the Claude Code sandbox at that proxy with `network.httpProxyPort`, and now `terraform` and `gh` can't verify certificates.

Go-based tools such as `gh`, `gcloud`, and `terraform` need the macOS system TLS trust service, `com.apple.trustd.agent`, to verify TLS certificates in this setup. Sandboxed commands can't reach it by default. The Claude Code setting `sandbox.enableWeakerNetworkIsolation`, a Boolean that defaults to `false`, lets them reach it when set to `true`:

```json
{
  "sandbox": {
    "enabled": true,
    "enableWeakerNetworkIsolation": true
  }
}
```

The cost is weaker security: access to the trust service opens a potential data exfiltration path. Without a MITM proxy, the right fix is different, namely listing the failing tools in `excludedCommands`.